Shoko Sakamoto, a product manager at Rakuten, used agents to scale the products she managed, according to Yusuke Kaji, the company's General Manager of AI for Business, in a Q&A with Anthropic on Claude Managed Agents. Kaji said she oversaw major releases every two weeks when it used to take a quarter, while ensuring that growth was financially sustainable. He called it "a speed we have never seen."